**Q: Inside a `.with_streaming_response` block in the Anthropic Python SDK, what are my options for getting at the body, and when does it get read?**

The body is read only when you call a reading method on the response. The main choices fall into three groups:

- **The whole body at once:** `.read()`, `.text()`, or `.json()`
- **Piece by piece:** `.iter_bytes()`, `.iter_text()`, or `.iter_lines()`
- **The object the method normally returns:** `.parse()`

For example, this code looks at a header first and then triggers the read with `.parse()`:

```python
with client.messages.with_streaming_response.create(
    model="claude-opus-5-6",
    max_tokens=1024,
    messages=[{"role": "user", "content": "Hello, Claude"}],
) as response:
    print(response.headers.get("request-id"))
    message = response.parse()
```

Keep the `with` block, which is required so that the response is reliably closed.